**Is there a standard best value for when to clear tool results and how many to keep? I'd like to set it once across all our agents.**

No single pair suits every agent. For the Claude API's `clear_tool_uses_20250919` edit (beta `context-management-2025-06-27`), `trigger` is the input-token threshold and `keep` is the number of recent tool results that survive. Good values depend on three things: how large the agent's tool results are, how often it revisits them, and whether re-fetching is cheap.

Changing these settings shifts how much the agent leans on its own notes versus calling tools again for cleared content. An agent reading local files can re-fetch at almost no cost, while one calling a rate-limited API cannot. Try several configurations on each agent's real workload and compare `context_management.applied_edits` in the responses.